"How Warp builds self-improving agents on Claude," an article by Michael Segner dated August 26, 2026, makes a general claim beyond Warp's own agents. It holds that any agent, no matter what its task, gets better over time if a loop is built into it from the start to capture human feedback signals and turn them into updates to skills, the files that encode an agent's knowledge. By the article's account, such loops expand agents from one-off helpers into capable systems that compound across an organization.